**Q: We recreate our Claude agents and memory stores in CI, and I'm afraid every pipeline run will make duplicates. Is there a declarative way to handle this?**

Yes: `ant apply`, which arrived in version 1.30.0 of the `ant` CLI on September 3, 2026. It creates and updates agents, environments, skills, memory stores, and deployments from files kept in your repository. You describe each resource in a file, run the command, and approve the plan it prints.

```bash
ant apply
git add claude-lock.json
```

The duplicate problem is solved by `claude-lock.json`, the lockfile that `ant apply` writes. Commit it. Later runs, whether on a laptop or in CI, then update the same resources instead of creating new ones.